A shell script that signs its own cURL calls to Claude Platform on AWS may run under an IAM role on one machine and under long-term IAM user credentials on another. The first case uses temporary credentials, as SSO and STS also do, and needs one extra header. The second case should leave that header out. The beta SDK clients look at the credential source and decide on their own, while cURL leaves `x-amz-security-token` to the script's author.